To give users no default Quick Entry shortcut in Claude Desktop on a third-party (3P) deployment, supply the string `off`, because `false` is not the accepted form. To assign keys instead, combine `Ctrl`, `Cmd` or `Super` with `Alt` or `Shift` and one more key, written with exact case. `Insert`, `Capslock` and `F5` are excluded, and `double-tap-option` works only on macOS. These values belong to the key `quickEntryDefaultShortcut`, and a rejected value counts as unset. Avoid a shortcut that users rely on in other apps, since those apps stop receiving it while Claude is running.

```json
{ "quickEntryDefaultShortcut": "off" }
```